To stop repaying for the same transcript whenever an executor model goes back for more guidance, have each consultation leave a cache entry that the next one reads. The later call is then charged only for the delta. The Claude API's beta advisor tool does this within a single conversation once one field is added. This Python definition uses Claude Opus 5.6 as the advisor model:

```python
tools = [{"type": "advisor_20260301", "name": "advisor", "model": "claude-opus-5-6", "caching": {"type": "ephemeral", "ttl": "5m"}}]
```

The field that does the work is `caching`. It breaks even at roughly three advisor calls, so it suits long agent loops.